# How to take an MCP SDK through a specification release

These steps are for maintainers of a Model Context Protocol (MCP) SDK. A SEP is a proposal that the MCP Core Maintainers review and vote on, and hard freeze is the point, 1 month before release, after which the specification changes only for critical fixes.

1. **Start at acceptance.** Begin implementing a SEP as soon as it is accepted. When the specification text proves ambiguous, tell the SEP's author and sponsor while a fix can still be merged.
2. **Publish a beta.** A Tier 1 SDK ships its beta 1.5 months before the release, which leaves client and server developers half a month to report issues before hard freeze. SDKs in other tiers are encouraged to keep the same beta schedule.
3. **Write complete beta release notes.** Name the specification release being targeted, the functionality available, the known gaps, and the place to send feedback.
4. **Keep the readiness summary current.** Work with the release managers so that this public summary shows SDK versions, conformance results, gaps, owners, and expected resolution dates.
5. **Publish a stable version.** For Tier 1, the stable version is due before the specification itself is published.

The beta and stable deadlines cover the features that the tiering policy requires. Experimental features and extensions are outside them.

If either milestone is missed, release managers escalate the miss to the Core Maintainers and the SDK Working Group and mention it in the release guidance. The specification is still released on time, and the SDK's tier does not change automatically.